An airline's support team takes customer phone calls through Zoom Contact Center, and its integration lead, Yuki, wants live call audio to reach an analysis server. Her team has handled meeting streams before, and she asks whether they must learn a different transport.

They do not. The `zoom-rtms` skill in the partner-built Zoom plugin for Claude says that Zoom Contact Center Voice should be treated as the same transport model as other Zoom Realtime Media Streams (RTMS) products, because the core signaling/media socket model is shared across products once connected.

The differences lie in the events and the setup. Contact Center Voice adds its own RTMS/ZCC Voice event family, with product-specific event payloads and product-specific stream/session identifiers. Its app type is a Contact Center or approved RTMS integration. Yuki's team carries over the socket model and handles the Contact Center events and identifiers separately.